**Six bullets at most**

No slide may hold more than 6 bullet points, margins are 0.5 inches on every side, and charts are limited to brand colors. Each slide follows one of four templates: title slide, section divider, content slide or data slide. These PowerPoint rules were written for the fictional Acme Corporation brand and come from `applying-brand-guidelines`, an example custom skill in Anthropic's claude-cookbooks repository.